`.claude/commands/review-pr.md` is a command file in the GitHub repository anthropics/claude-code-action, the home of Claude Code Action, a general-purpose Claude Code action for GitHub pull requests and issues. Its frontmatter, the metadata block at the top of the file, gives this description:

```
description: Review a pull request
```

The body of the file opens by telling Claude to "Perform a comprehensive code review using subagents for key areas", so the review work is divided among subagents that each cover one area.